**Why an orchestrator may use agents you never listed**

An orchestrator in Claude Managed Agents (beta) can define agents of its own, and those run on the same model as the orchestrator. It can also write a program that the server executes to run many agents and merge their results. The first capability is called inline agents, and the second is called workflow runs. Neither has to be switched on: both are active by default when the orchestrator's `multiagent` block uses the type `multiagent_20261001`.